**Long agent runs with a handler that can't stay connected**

In a production deployment of Claude Managed Agents, a single turn may take minutes, and the handler that started it may be unable to keep a connection open that long. Streaming is the wrong tool there, because it depends on a long-lived server-sent events connection and a process that stays alive for the full turn. Choose one of two alternatives instead: poll the session's events with `events.list` until the turn ends, or use the `session.status_idled` webhook.